A Model Context Protocol (MCP) client that wants to know which tools a server has sends a request with the method `tools/list`. Under the 2026-07-28 schema, the server answers with a result whose `tools` array contains one definition for each tool available to call, such as a `get_weather` entry that expects a `location` argument. The type of every element in that array is the `Tool` interface, which is MCP's definition of a client-callable tool.